**Our Enterprise organization is about to get Zero Data Retention for Claude Code. Do I have to go through the settings and switch off anything that stores prompts?**

No. Once Zero Data Retention (ZDR) is enabled for a Claude Code organization on Claude for Enterprise, certain features that depend on storing prompts or completions are disabled automatically at the backend level. They are cloud sessions, the unified Chat and Cowork experience, Claude Tag, Artifacts in Claude Code, feedback submission and Remote Control. Treat that list as open-ended, because features added in the future may also be disabled under ZDR if they need to store prompts or completions.